# Decision guide: which ChEMBL search tool matches your starting point?

The ChEMBL connector for Claude, which reaches EMBL-EBI's curated database of bioactive molecules, offers six primary tool calls: `compound_search`, `target_search`, `drug_search`, `get_bioactivity`, `get_mechanism` and `get_admet`. Three of them are searches, and they differ in what you already know when you begin.

**You have a molecule.** The tool for this is `compound_search`. It accepts a name, a ChEMBL ID, or a chemical structure written as SMILES, a text notation for molecules such as `CC(=O)Oc1ccccc1C(=O)O`. The results include molecular properties, synonyms, approval status, and ATC classifications.

**You have a protein, enzyme or receptor.** Biological targets belong to `target_search`, which looks them up by name, gene symbol, or organism. It returns protein accessions, Gene Ontology annotations, and cross-references to UniProt and other databases.

**You have a disease.** When the question begins with a therapeutic indication, `drug_search` fits. It uses MeSH disease terminology to find both approved drugs and clinical candidates, and it reports each drug's development phase, approval dates, and safety warnings.

| Starting point | Tool | Search by |
|---|---|---|
| Molecule | `compound_search` | Name, ChEMBL ID, SMILES |
| Biological target | `target_search` | Name, gene symbol, organism |
| Disease | `drug_search` | Indication, in MeSH terminology |

The remaining three tools supply other kinds of detail: activity measurements for compound-target interactions (`get_bioactivity`), mechanisms of action for approved drugs (`get_mechanism`), and calculated drug-likeness properties (`get_admet`).